An app headed for the Zoom App Marketplace should ask for no more OAuth scopes (permissions) than it needs. Specific scopes such as `meeting:read`, `meeting:write` and `user:read` are the kind to request, while `account:read:admin` and `account:write:admin` count as overly broad. A recommended list looks like this:

```javascript
// Good - specific scopes
const scopes = [
  'meeting:read',
  'meeting:write',
  'user:read'
];
```

This advice comes from the Marketplace Publishing & ISV Guide, a document in the partner-built Zoom plugin for Claude that is hosted in Anthropic's knowledge-work-plugins repository on GitHub.